**Removing a spend limit from the command line**

Two shell variables supply what this command needs: `$SPEND_LIMIT_ID` holds the ID of the spend limit to remove, and `$ANTHROPIC_API_KEY` holds the API key, which travels as `Authorization: Bearer` followed by the key.

```bash
curl https://api.anthropic.com/v1/organizations/spend_limits/$SPEND_LIMIT_ID -X DELETE -H 'anthropic-version: 2026-10-21' -H "Authorization: Bearer $ANTHROPIC_API_KEY"
```

The command also sets `anthropic-version: 2026-10-21`, a header that is optional here. The Claude API endpoint it reaches is the beta Delete Spend Limit endpoint, which returns HTTP 200 with `type` set to `"spend_limit_deleted"` on success.